A finance analyst at a software company is asked to forecast what reusing stored context will do to the monthly AI bill. She needs to know what drives the charge and how storing context compares with reading it back.

For Anthropic's prompt caching, cached prompts are priced on the number of input tokens cached and how often that content is used. Two operations matter: a cache write stores content, and a cache read uses it again. In the beta announcement for Claude 3.5 Sonnet, Claude 3 Opus and Claude 3 Haiku, Anthropic said a write cost 25% more than the model's base input token price and a read cost 10% of that price. Cache read pricing differs by model, so the 10% figure does not hold for all models, and she should check Anthropic's pricing page for the model her company uses.